**Handover letter: the trivia bot that runs on Claude Sonnet 5.5**

Tomasz,

You inherit the quiz-night bot on Monday, so here is what I know about the model behind it.

It calls Claude Sonnet 5.5, whose status is Active (legacy). We use the Claude API, but you have six other places to get it if our hosting changes: Amazon Bedrock, Amazon Bedrock (bedrock-runtime), Claude Platform on AWS, Microsoft Foundry, Claude Models on Google Cloud (Google managed), and Claude Models on Google Cloud (Anthropic managed).

Our house-rules prompt is 20,000 tokens and goes through prompt caching, which bills cache writes and cache reads at separate prices. On this model a 1-hour write is $4 per million tokens, a 5-minute write is $2.50, and a read is $0.10, against $2 for ordinary input. One 1-hour write of the rules costs $0.08, and each read costs $0.002 instead of $0.04. If you trim the prompt, keep it at 512 tokens or more, because anything shorter cannot be cached on Claude Sonnet 5.5.

People will suggest switching models to get more room. None of the current lineup offers that: Claude Fable 5.2, Claude Opus 5.6, Claude Sonnet 5.6, and Claude Haiku 5.5 have the same 1M-token context and 128K-token synchronous output limit that we have now. The base input / output price per million tokens is what moves. Fable 5.2 is $8 / $40, Opus 5.6 is $4 / $20, Sonnet 5.6 matches our $2 / $10, and Haiku 5.5 starts from $0.10 / $0.50.

Amara